`custom_tool_use_id` and `is_error` are two fields of the `user.custom_tool_result` event, which a client sends to a Claude Managed Agents (beta) session after running a custom tool. The first holds the `id` of the `agent.custom_tool_use` event that requested the call, and that value pairs the result with its call. The second is a boolean: `False` when the tool succeeded, `True` when it failed. In this Python helper, `call_id` is that event's `id`:

```python
def result_event(call_id: str, text: str, is_error: bool) -> dict[str, object]:
    return {
        "type": "user.custom_tool_result",
        "custom_tool_use_id": call_id,
        "content": [{"type": "text", "text": text}],
        "is_error": is_error,
    }
```